**Matching a host and its subdomains in a browser allowlist**

A host passes when it equals an allowed name or ends with `.` plus that name, and only over `http` or `https`; `about:blank` passes too. Getting the host reliably takes preparation: supply `https://` when no scheme leads the string, convert backslashes (a browser treats `\` as `/` in web URLs), and use a real parser. This logic is `isAllowed`, the TypeScript example for Claude's beta browser toolset URL policy. Python's version uses `urlsplit`. Neither is fit for production.

```typescript
const ALLOWED_HOSTS = ["example.com", "iana.org"];
const SCHEME_PREFIX = /^[a-z][a-z0-9+.-]*:/i;

function isAllowed(url: string): boolean {
  if (url.toLowerCase() === "about:blank") {
    return true;
  }
  const withScheme = SCHEME_PREFIX.test(url) ? url : `https://${url}`;
  const parsed = URL.parse(withScheme.replaceAll("\\", "/"));
  const host = parsed?.hostname ?? "";
  const listed = ALLOWED_HOSTS.some((name) => host === name || host.endsWith(`.${name}`));
  return (parsed?.protocol === "http:" || parsed?.protocol === "https:") && listed;
}
```